**New to this. After the fill script produces my output PDF, Claude is supposed to look at it as images to check the text landed properly, yes?**

Yes. In the FORMS.md guide of the anthropics/skills pdf skill, the last step for a PDF form without fillable fields is "Step 4: Verify Output". Claude is told to convert the filled PDF to images and verify the text placement, using this command:

```
python scripts/convert_pdf_to_images.py <output.pdf> <verify_images/>
```

The input here is the filled output PDF, and the second argument is the directory that receives the page images. If the text turns out to be mispositioned, the guide follows up with checks that depend on how the coordinates were obtained.